# How to Page Through a Skill's Versions with curl (Claude API, Beta)

These steps retrieve every version of one skill from the beta List Skill Versions endpoint, called directly on the Claude API at `api.anthropic.com`.

**1. Make the first request.** Set `SKILL_ID` and `ANTHROPIC_API_KEY` in the shell. The key travels as a bearer token:

```bash
curl https://api.anthropic.com/v1/skills/$SKILL_ID/versions \
    -H 'anthropic-version: 2026-10-21' \
    -H "Authorization: Bearer $ANTHROPIC_API_KEY"
```

**2. Choose a page size if the default does not suit.** Without a `limit` query parameter, a page holds up to 20 results. The optional `limit` accepts any number from 1 to 1000.

**3. Inspect the two top-level fields.** The versions arrive in `data`, an array of `BetaSkillVersion` objects. Beside it sits `next_page`, which holds either a string token or `null`.

**4. Request the following page.** When `next_page` is a string, copy it into the optional `page` query parameter. The response field is named `next_page`, while the request parameter is named `page`. Here the token is stored in the shell variable `NEXT_PAGE`:

```bash
curl -G https://api.anthropic.com/v1/skills/$SKILL_ID/versions \
    --data-urlencode "limit=100" \
    --data-urlencode "page=$NEXT_PAGE" \
    -H 'anthropic-version: 2026-10-21' \
    -H "Authorization: Bearer $ANTHROPIC_API_KEY"
```

**5. Stop at `null`.** Repeat step 4 with the token from each new response. A `next_page` value of `null` means that no more results are available.